**Migration diary: moving a report-writing agent (Python SDK)**

*Illustrative notes from porting a Claude Agent SDK agent to Claude Managed Agents (beta) on the Claude API.*

**Day 1.** Listed the networking and runtimes that the agent depends on, then created an environment, the configuration that sessions run in, with `client.beta.environments.create()`. Copied the system prompt and tool list into an agent definition with `client.beta.agents.create()`.

**Day 2.** The agent used to read three spreadsheets from a local folder. Built-in tools now run in the session sandbox, so I uploaded the files through the Files API and mounted them as session `resources`.

**Day 3.** Deleted the old loop. Two calls took its place:

```python
session = client.beta.sessions.create(
    agent={"type": "agent", "id": agent.id, "version": agent.version},
    environment_id=environment.id,
)

with client.beta.sessions.events.stream(session.id) as stream:
    for event in stream:
        print(event.type)
```

Over HTTP these are `POST /v1/sessions` and `GET /v1/sessions/{session_id}/events/stream`.

**Day 4.** Our `publish_report` function is now declared as a custom tool. Nothing dispatches it for me: each call arrives as an `agent.custom_tool_use` event, and I answer with `user.custom_tool_result`. The old `PreToolUse` hook checked the report title and the `PostToolUse` hook wrote a log line. Both went into the same branch of the event loop, one on each side of the handler, since every such event reaches my code before I reply.

**Day 5.** We relied on plan mode to outline a report before writing it. The replacement is a pair of sessions: a first one that only plans, then a second that carries the plan out.

**Day 6.** Ran a test session end to end. Production traffic moves only after that run.